**Decision guide: act on it or note it? Changes around the Zoom Meeting SDK for Android**

The Zoom plugin for Claude, found under `partner-built/zoom-plugin` in the anthropics/knowledge-work-plugins repository, includes an Android versioning and compatibility reference in its Meeting SDK skill. That reference separates practices a developer should follow from quirks of Zoom's documentation. The cases below show which is which.

**You are declaring the SDK dependency in Gradle.** Act: the reference's practice is to pin the SDK artifact to its exact version.

**You are comparing two SDK releases.** Act: follow the enum and interface additions that appear between them, which is the second of the reference's three compatibility practices.

**You have just updated the SDK.** Act: validate custom UI flows, and do so after each update. This completes the set of three practices.

**A docs page title ends with text such as `| MSDK | And`.** Note it and move on. The reference describes such suffixes as artifacts of inconsistent doc generation, and says they do not reflect functional API differences.

**You find both `add-features` sections and `custom-ui/default-ui` sections in the docs.** Note it. The reference records that Zoom's Meeting SDK Android docs include legacy path variants as well as current ones, and it names these two sets of sections as the variants.

The first three cases concern the build and the app's behavior, while the last two concern only how Zoom's documentation is organized and titled.